The destination of Claude Code's OpenTelemetry data can't be chosen from `env` in `.claude/settings.json` or `.claude/settings.local.json` on v2.1.282 or later. Claude Code drops `OTEL_EXPORTER_OTLP_*` names ending in `_INSECURE`, `_CLIENT_KEY`, `_CERTIFICATE`, `_PROTOCOL`, `_HEADERS`, or `_ENDPOINT`, whether per-signal like `OTEL_EXPORTER_OTLP_METRICS_HEADERS` or generic like `OTEL_EXPORTER_OTLP_ENDPOINT`. It drops `OTEL_EXPORTER_PROMETHEUS_PORT` and `OTEL_EXPORTER_PROMETHEUS_HOST` as well. The value `none` is still honored, because it turns something off, for the three selectors `OTEL_TRACES_EXPORTER`, `OTEL_METRICS_EXPORTER`, and `OTEL_LOGS_EXPORTER`.